**Q: A new teammate just joined and I'm scripting onboarding in Go. How do I put someone into a workspace and then check who's in it, using Anthropic's SDK?**

Use the `client.Organization.Workspaces.Members` service of the Anthropic Go SDK (anthropic-sdk-go). `Add` takes a context, the workspace ID string, and an `anthropic.OrganizationWorkspaceMemberAddParams` body. It sends POST /v1/organizations/workspaces/{workspace_id}/members and returns an `*anthropic.WorkspaceMember` along with an error. `List` takes a context, the workspace ID string, and an `anthropic.OrganizationWorkspaceMemberListParams` query. It sends GET to the same path and returns `*pagination.Page[anthropic.WorkspaceMember]` along with an error. In both methods the string argument is the workspace ID.

```go
var body anthropic.OrganizationWorkspaceMemberAddParams // the member to add
member, err := client.Organization.Workspaces.Members.Add(ctx, workspaceID, body)

members, err := client.Organization.Workspaces.Members.List(
	ctx, workspaceID, anthropic.OrganizationWorkspaceMemberListParams{},
)
```